Organizations on Enterprise and API accounts gained a way to build their own list of permitted network addresses on November 5, 2026. On that date Anthropic's changelog carried an entry titled "Set up your own IP allowlist in the Claude Console," marked as a beta release. The control it describes, the IP allowlist, is found on the Claude Console's Security page, where it can be turned on and where the allowed addresses are listed.